The `allowed_hosts` list of a Claude Managed Agents (beta) environment reaches the agent's web tools as well: when the environment's `networking` is `limited`, the list also applies to `web_search` and `web_fetch`. The condition matters. With `unrestricted` networking the environment does not limit these two tools, and neither does a self-hosted environment, to which `networking` does not apply. Per-tool restrictions remain available separately in the agent toolset.